# Decision Guide: Should Your MCP Server Be an MCPB?

MCPB packages a local MCP (Model Context Protocol) server with its runtime so that a user installs a single file. The `build-mcpb` skill in the mcp-server-dev plugin (anthropics/claude-plugins-official) calls it the secondary distribution path, meant for servers that must run on the user's machine. These questions apply its advice.

**Does the server only call a cloud API?** If so, stop. The skill's label for this case is "a remote server wearing an MCPB costume." Local execution brings the user no benefit, and you would be shouldering local-security work without cause. You almost certainly want a remote HTTP server, which the `build-mcp-server` skill covers.

**Are you worried that going local means giving up interactive UI?** It does not. The widget mechanism is transport-agnostic, so an MCPB server serves UI resources exactly as a remote MCP app does. A file picker that browses the real disk and a dialog that controls a native app are both possible. The `build-mcp-app` skill teaches widget authoring, and only the place where the server runs is different.

**Are you counting on the platform to limit what the server can do?** MCPB will not do that. In contrast to mobile app stores, it enforces no permissions and provides no sandbox. The manifest contains no `permissions` block, and the server executes with full user privileges, so security falls to you.

**Is the server written in Python with native extensions?** Packages such as numpy need a build for each platform you target. The skill suggests avoiding native dependencies if you can.